**We have a parent organization with several linked child organizations. Can one key check connector requests in a child org, or do I need a separate key for each?**

One key can do it, provided it's the right kind. On the Get Connector Request endpoint of the beta Connectors API (Claude Enterprise only), the optional `organization_id` query parameter lets you read a child organization of the parent instead of the organization where the key was created.

This works for a `read:compliance_org_data` or `read:org_audit` key that was created for all of the parent organization's linked organizations. Pass the child either as its UUID or as its `org_`-prefixed ID. Note that `read:compliance_org_data` is accepted only while the Compliance API is enabled.